Sign Out User is a beta Organization endpoint in the Claude API that signs a member out of Claude everywhere while leaving them in the organization. It ends the member's sign-in sessions and removes their trusted devices wherever they use Claude. That reach goes beyond the calling organization and covers other organizations and individual plans too.

```
POST /v1/organizations/users/{user_id}/sign_out
```